**My trace shows `get_weather` and `web_search` at different depths with different prefixes. Is something broken?**

Nothing is wrong: the two tools ran in different places. In a combined OpenTelemetry trace of a Claude SDK tool-runner loop, a tool that the runner executes in your process gets an SDK INTERNAL span named `anthropic.custom_tool_use <name>`. So `anthropic.custom_tool_use get_weather` hangs directly under `anthropic.messages.tool_runner`, beside the CLIENT request spans.

A server-side tool runs inside Anthropic, so the Claude API reports it as `anthropic.tool_use <name>`. You'll find `anthropic.tool_use web_search` under the SERVER `anthropic.messages.create` span of the request that used it. That API span reaches you only with a Console telemetry destination (your backend's registered OTLP endpoint), on the Claude API only. SDK and API spans are both in beta.